`plan-train-journey` is one of three skills in the RailCore plugin for Claude. It uses RailCore to plan an Indian Railways train journey between two places on a given date. The skill is meant for moments when someone asks which train to take, or how to get from one Indian city or station to another by train.